**Q: A colleague says the diagnostic report from Claude Desktop on third-party (3P) leaves out conversations, so I can forward it unread. Is that right?**

Only the first half is right. The report holds the configuration state, application logs, and environment details, and conversations aren't included. The logs can still carry user content, though. A log line can quote text from a file, a message, or a tool's output, and it can name items such as files, folders, chats, and tasks.

Claude Desktop on 3P masks details that match known patterns, such as email addresses and common access token formats, and that masking doesn't cover text outside those patterns. Review the files in the `.zip` before you send it to your Anthropic representative.